The build-connector skill in Anthropic's Small Business plugin limits Claude to two kinds of authentication when it connects an owner's software: tokens and OAuth, a way of granting access without handing over a password. In its example, the owner creates a read-only API token and adds it through the connector settings, not in the chat. When a system offers only password authentication, Claude is told to say so and let the owner decide with that knowledge, instead of working around the limitation.